Fatima coordinates volunteers for a food bank and asked Claude Code to add two shift records to her scheduling service. Both calls ended with `MCP server "<name>" connection closed before the tool call was answered`, which appears when a call to an HTTP MCP server or a claude.ai connector loses its connection before the answer arrives. She checked the service: Saturday's record exists and Sunday's does not.

For Saturday, the tool must not run again. She should tell Claude that the record was created, because Claude received the error in place of the tool's result.

For Sunday, she asks Claude to run the tool again. Reconnecting first is unnecessary, since Claude Code connects to the server again for the next call to one of its tools.